**Draining buckets that skip the pre-save check**

**Draining** is the status of a customer-owned Amazon S3 bucket that a Claude workspace once used and none uses now, under Enterprise Frontier Safeguards (EFS, beta). Selecting such a bucket again carries a risk in two cases: on Claude Platform on AWS, and when the roles have fixed names. There, Anthropic runs no check ahead of the save, so the save can go through although Anthropic can't write to the bucket. If you removed the IAM roles, hold off selecting the bucket until they're back.